A weather-briefing service for sailors sends the Claude Messages API a fixed forecasting handbook, then the current timestamp, the boat's position, and the skipper's question. The developer wants to stop paying full processing for the handbook on each call and is unsure where to mark the reusable part.

Prompt caching with an explicit breakpoint fits. A breakpoint is a `cache_control` field on a content block, and it belongs on the last block that stays identical from request to request. This prompt has a static prefix and a varying suffix, so the right spot is the end of the prefix: the handbook's final block gets this field.

```json
"cache_control": {"type": "ephemeral"}
```

The timestamp, the per-request position, and the incoming message all come after that block and carry no marker. Marking any of them would tie the cache entry to content that differs next time.